**Q: One tool on my Claude connector is something I never want used. Remove the whole connector?**

There's no need, because Claude lets you block tools individually. Go to your connectors list at claude.ai/customize/connectors/yours, select the connector, and set that tool's permission to **Blocked**. Blocking tools you don't need is a recommended precaution for custom connectors, the remote MCP servers added to Claude by URL, since their tools can create, modify, or delete data and take actions on your behalf. It's a different control from the toggles in the chat **+** menu, which turn an entire connector on or off rather than a single tool.